"The job ends by posting to our team channel, so it's really just a chat task," argued a developer at a recipe-video startup. The job in question writes a weekly viewership report and then posts it.

For a Claude Managed Agents scheduled deployment (beta header `managed-agents-2026-04-01`), the deciding question is what each cron-fired run exists to produce. When that is one deliverable, such as a weekly report, a findings file, a dataset or a PR, the default starting event in `initial_events` is `user.define_outcome` with a drafted starter rubric. Sessions follow the same default. The deliverable gives the outcome grader an artifact to score.

Emailing or posting the result afterwards doesn't change this, so the viewership report keeps its outcome and the developer drafts a rubric for it. A `user.message` is for runs that are conversational, have no checkable output, or only change records in outside systems.